A developer who wants to turn unstructured text into a knowledge graph with Claude can follow a tutorial that works through named entity recognition, relation extraction, entity resolution and entity summarization. Alongside the notebook come gold-standard triples to test against and scripts that score precision and recall. These materials are `guide.ipynb`, `data/` and `evaluation/` respectively, and together they form Anthropic's knowledge graph guide at `capabilities/knowledge_graph` in the claude-cookbooks repository.